Who turns on reasoning between tool calls when an agent runs on Managed Agents? The product does. Because Managed Agents sets adaptive thinking, everything that is part of adaptive thinking comes along, including the ability to think about a tool result before acting on it. That ability is named interleaved thinking, and its state in Managed Agents is always on. An agent there on Claude Sonnet 5.5, for example, can revise its plan after a lookup with no enabling step from the developer.